`count_tokens` measures how large a prompt or file is in tokens, and it does so without running inference on a Claude model. In a Claude API cost review it supplies the sizes behind an estimate. A system prompt or an attached file can be counted, and the count combined with current rates from Anthropic's Pricing page to project spend. It is useful when an organization has no usage reports to read and the baseline has to be estimated from the code.